Users of a coding tutor report answers that stop mid-sentence, yet the logs show a 200 for each of those Claude API calls. The tutor streams its replies, and its error handling looks only at the HTTP status.

In a streaming response over server-sent events (SSE), an error can occur after the API has already returned a 200. Such a failure doesn't follow the standard HTTP error mechanisms. It arrives as an error event in the middle of the stream, so a status check at the start misses it.

Retries differ as well. The SDK retries a failed request up to two times by default, but it doesn't retry an error in a stream.

The developer needs to catch errors in the code that consumes the stream. The tutor can then decide what to do with the partial answer, such as flagging it as incomplete or sending the request again itself.